**Deleting an imported chat or task**

Deleting an imported chat or task in Claude Desktop on third-party (3P) removes anything that was added to it since the import. Deleting a chat also removes the live artifacts, designs, and slide decks made in that chat. Importing a new export file doesn't bring back what the user made or changed on the new device. Before deleting, the user saves a copy of each needed live artifact, design, or deck on the new device and opens each copy to check that it has what they need.